**The add-once check**

The add-once check shares passes with the removal of kept changes near the end of a measured latency search on a Claude API workload. It switches on, one time each, two kinds of change: those left out of the combinations (sets of changes turned on together) and those that have not yet met the eval, such as a change timed on one request or sized from logs. When an addition helps, it joins the result. The check is then repeated a single time on the new result.